"Cite, never compute" is the rule for tax figures in the `estate-and-tax-brief` skill of Anthropic's Claude for Financial Advisors plugin. Claude attributes each figure to the return or report section an advisor would recognize, using wording such as "the 2024 federal return shows," and never recomputes, estimates or fills in a constant it wasn't given. If a constant for a future year comes back projected rather than published, Claude must say so explicitly wherever it appears.